Hana teaches secondary school mathematics and has sketched a trading idea in a notebook. Before acting on it, she wants to learn how such an idea would have fared against past prices, and she wonders whether she can test that from inside Claude.

Trying a strategy on historical data is called backtesting, and the Revolut X plugin for Claude lists it among its abilities: users can "backtest trading strategies on Revolut X" through natural language. The plugin, made by Revolut LTD., includes two tools with "grid" in their names:

```
grid_backtest
grid_optimize
```

The first, `grid_backtest`, carries backtesting in its name, and the second, `grid_optimize`, names optimization. To use the plugin, Hana goes to the Revolut X page in the Claude marketplace and selects "Add to Claude". The same plugin also covers checking balances, viewing orders and analyzing markets.